**Scoping next sprint: how much work is a new connector for Security posture changes? Our SIEM pulls every activity from Anthropic's Compliance API feed today, unfiltered.**

You likely don't need that ticket. Changes recorded on the Security posture page in claude.ai Organization settings are part of the Compliance API Activity Feed. An organization that ingests the whole feed into its security information and event management (SIEM) system is therefore receiving them along with everything else.

The word "whole" matters here, since the statement applies to full-feed ingestion like yours. The feed records an activity when someone attests to a control (records how the organization stands on it), changes an attestation, or clears one. All of this depends on the Compliance API being enabled first, and reading the activities takes the `read:compliance_activities` or `read:org_audit` scope.